**Users of my Claude tutoring app wander off mid-conversation and come back. Do I stick with the default cache lifetime?**

Decide from data: count the gaps between consecutive requests in your conversations. The prompt cache lasts 5 minutes by default, and a 1-hour duration costs more to write, 2x the input price instead of 1.25x.

The 1-hour duration fits once about 1 gap in 20 falls between 5 minutes and an hour and few gaps exceed an hour. If about 60% or more of your pauses longer than 5 minutes also run past an hour, keep the default. On Claude Fable 5.2, Claude Fable 5.1, Claude Opus 5.5 and Claude Sonnet 5.5, keeping the 5-minute cache warm with extra requests can cost less. Choose the duration when a conversation starts.